**The Claude Code extension for VS Code: what it is**

Claude Code is available inside VS Code as an extension. Once it is installed, the editor gains a chat panel, a pane where you type messages to Claude and read its replies. The panel sits next to the files you are working on, so the conversation and the project stay in view together.

Claude does more in this panel than answer questions. It has four abilities within your project:

- reading files
- creating files
- editing files
- running commands

Suppose you have a project open and ask Claude to add a helper function and then run the tests. Claude can read the existing files to see where the function belongs, edit a file or create a new one, and run the test command.

For anyone who wants Claude Code in VS Code, the extension is the recommended way to use it. It also includes its own copy of Claude Code for the chat panel.

The extension is not limited to VS Code itself. It can be installed in Cursor, and in other editors that are built on VS Code.

Using the VS Code extension requires VS Code 1.94.0 or later, plus either a Claude plan that includes Claude Code or a Claude Console account if you pay for API usage.